**Questions a reviewing partner might ask about brief-section-drafter**

*What am I receiving?* The brief-section-drafter skill, in the litigation-legal plugin of Anthropic's claude-for-legal repository, produces a first draft and leaves the editing to a partner. It measures a good brief section by whether it is consistent with the case theory, cited to the record, in house style and checkable.

*What should I test in a pinpoint cite?* A pinpoint is a cite to a specific page, and the skill requires it to back the entire proposition. Where a sentence says opposing counsel said X, Y and Z but the one page cited supports only Z, the drafter should give each element its own page or shrink the claim to what that page supports.

*What is a "misgrounded citation"?* It is the skill's name for a cite that exists, to a passage that exists, where the passage doesn't support the proposition as stated. The skill says no other error more commonly erodes a lawyer's credibility in front of a court than a cite that supports only part of a claim.

*Where do these rules officially live?* The canonical text of the pinpoint rule and its companion rule on verbatim quotes is in the shared guardrails of the plugin's `CLAUDE.md`. The skill restates them because it is where the rule most often gets tested.

*What must an England & Wales trial witness statement contain?* For the Business & Property Courts or any CPR-governed proceeding, the skill says PD 57AC requires the witness's own words, no argument, identification of documents used to refresh memory, the required confirmation of compliance and the legal representative's certificate.

*Is US practice the same?* The skill says the rules for US depositions, declarations and affidavits differ while the discipline is the same: a declaration written in the declarant's voice by someone else is a credibility problem at best.